**Three questions that lead to a Claude Code approach**

Start by asking whether the tasks edit the same files, whether workers must communicate, and who should coordinate. Shared files call for worktrees (separate git checkouts), or for partitioned files in an agent team. Communication points to cross-session messaging between sessions you run, or to teammates messaging directly. For coordination in Claude Code, a script means dynamic workflows, and Claude overseeing a group means agent teams, which are experimental and off by default. Coordinating yourself means agent view, a research preview, and Claude delegating within a single conversation means subagents.